**A console-managed local MCP server doesn't start, or runs the profile's command**

On a Claude Desktop device using the Enterprise Admin Console's configuration, a local (stdio) MCP server that the console manages may fail to start on some devices. On others it may run with the command, arguments, and environment defined in the device's managed profile. The deciding factor is a name match: the profile's `managedMcpServers` must contain a local (stdio) server with the same name, or the app won't launch it. This rule is active when the managed profile goes beyond app-behavior keys and has `isLocalDevMcpEnabled` set to `false`.